A public library's chat helper needs to tell patrons whether a book is on the shelf. The developer already has a catalog query in the backend but has no way of letting Claude know that it exists or what to pass to it.

The Claude API handles this with a user-defined tool, a definition that the developer writes for their own function. Three fields are required. The `name` identifies the tool, the `description` explains it to Claude, and the `input_schema` is a JSON Schema for the inputs that the tool accepts.

```json
{
  "name": "check_availability",
  "description": "Call this when a patron asks whether a book can be borrowed now",
  "input_schema": {
    "type": "object",
    "properties": {
      "title": {"type": "string", "description": "Book title"}
    },
    "required": ["title"]
  }
}
```